A QA engineer repairs the missing brace that Claude Code reported in her `--agents` value, reruns `claude`, and gets a different complaint. She suspects her fix broke something. It did not: Claude Code runs its checks in order and stops at the first that fails, so a second kind of problem shows only after the first is fixed.

1. If the value begins with `{` but doesn't parse as JSON, or an `--agents` file's contents don't parse, there is one `invalid JSON:` line with the JSON parser's own message.
2. If it parses but a definition doesn't match the schema for CLI-defined subagents, there is one line per problem.
3. If an agent name starts with `-`, the line is `<name>: agent names must not start with '-'`.

She keeps fixing and rerunning until the session starts.